**Which ports does a Claude Code MCP URL pattern cover?**

An MCP server on a non-default port is covered by `https://*.example.com/*` but not by `https://mcp.example.com/*`, although neither pattern mentions a port. The difference is the `*` in the hostname: it extends the match to all ports, here on any subdomain of `example.com`. Spelling the hostname out in full restricts the match to the default port for the scheme, meaning 443 with `https` and 80 with `http`. Claude Code applies this rule to any `serverUrl` entry in its MCP allowlist or denylist that omits the port.